Medium formality is shared by cold outreach, discovery calls and follow-up emails in Tribe AI's Brand Voice plugin for Claude Cowork, and the differences lie elsewhere. Energy runs high for outreach, medium-high on discovery calls and medium in follow-ups, while technical depth is low, medium and low-medium respectively. Their key principles, in the same order, are "Hook fast, earn attention", "Ask more than tell" and "Add new value each touch". These settings come from the Tone-by-Context Matrix in the plugin's guideline template.